Your code sends one request asking `claude-opus-5-6` which of two electric cars currently has the longer range. Before the answer arrives, the model may look up the first car, read the results that the API supplies, and then look up the second. The prompt is what the model uses to judge when to search, while the API runs each query. Only when the turn ends does the final answer with cited sources appear. This repeated cycle is how the Claude API's web search tool operates.